Tool error interception, meaning a chance to examine a failed tool call's result before Claude receives it, is not currently supported by the beta tool runner in the Claude API's Go SDK. When a handler (the Go function behind a tool) returns an error, the runner internally turns it into a tool result flagged `is_error: true`. Customizing the content has to happen earlier: deal with the error in the handler itself and return a result where you would have returned the error.